**Q: Our team reaches Claude through a cloud provider. I'd heard that retrying refused batch requests was a beta thing only for Anthropic's own API. Is that so?**

No. The pattern, in which you find the refused requests in a batch's results and send them to another model in a second batch, is listed as stable on the Claude API and on these cloud platforms:

- Amazon Bedrock
- Amazon Bedrock (bedrock-runtime)
- Claude Platform on AWS
- Claude Models on Google Cloud (Anthropic managed)
- Claude Models on Google Cloud (Google managed)
- Microsoft Foundry

Counting the Claude API, that is seven platform listings, and all seven are marked stable rather than beta.